Suppose a Rust service needs to call the Claude API, and its developer asks Claude for help. The examples that come back use cURL or raw HTTP. Swift and C++ projects get the same treatment, since these three languages fall outside the supported list. Offering cURL/raw HTTP examples for unsupported languages is how the `claude-api` Agent Skill, which is bundled with Claude Code, handles such projects.